A freshly added Claude Tag Bundle credential has no usage time yet. The API gives `null`, which a Go program sees as `time.Time{}`, a Java program as `Optional.empty()`, Ruby as `nil`, and Python or Rust as `None`. Once the credential has been used, the value is an RFC 3339 timestamp, and it may trail the most recent use. The response field in question is `last_used_at`, returned by the Claude Tag API, which is in beta and offered only to Claude Enterprise organizations.